**New directory, every step, chosen replica count**

Three things define how another cluster is deployed for a Claude Enterprise MCP tunnel that is already running elsewhere. Work happens in a fresh directory. The procedure is followed from its first step to its last. The `gateway.replicaCount` is the one picked earlier, within the cap of three tunnel clients across all installs. The procedure in question is the Helm setup, which flags each step that changes for another install of an existing tunnel.